**`BetaSkillVersion` and `BetaDeletedSkillVersion` in the Anthropic Java SDK**

These two classes represent skill versions in the beta Skills service, `client.beta().skills()`. Anthropic Java SDK 2.59.0 (2026-08-27) introduced them as replacements for the `Version*Response` classes. From that release a `BetaSkillVersion` was addressed by its `id()`, a value beginning with `skver_`. The `version()` field, which had held a Unix timestamp, was removed.

```java
// skillVersion is a BetaSkillVersion
skillVersion.id();  // skver_…
```